# Worked example: laying out a two-page Group A worksheet

Suppose Claude is running the `k12-lesson-differentiation` skill from Anthropic's k12-teacher-skills repository, and the lesson has three tier worksheets bound for a Design canvas. The Group A worksheet needs two sheets of paper.

**Pages.** Each document gets a canvas page of its own with a plain name: "Group A worksheet", "Group B worksheet" and "Group C worksheet". The canvas opens on the first document's page. All Group A artboards stay on the Group A page, so exporting that page's artboards produces that worksheet and nothing else.

**Artboards.** An artboard stands for one printed sheet. Two sheets mean two fixed US-Letter artboards of 816 × 1056, set left to right in reading order and named for document and page number:

```
worksheet_group_a-p1
worksheet_group_a-p2
```

The plain name, "Group A worksheet", is the title. One tall or flowing page is not an option, since worksheets are always fixed pages.

**Height.** Claude plans each page's height before writing it, because anything rendered past a page's limits is cut off. It fills the first page before starting the second. The break comes when the next task or section will not fit, or where `differentiation.json`, the file holding the lesson's content, starts a new page. If a writing space or grid is the last thing on the first page, it extends to the bottom margin. The spare height is added to the area where the student writes and never to a header.

**Order of writing.** The canvas settings go in first: every artboard listed in order, one canvas page per document named for it, and the opening page. After that come the artboards, in one batch per document, so the two Group A artboards are written together.